Every morning a news site tags four thousand archive photos' captions with Claude, one caption after another in a loop. Editors need the tags before their first meeting, and the run has started finishing late.

Here the whole job must finish sooner, and the Claude API workload has two levers. The developer can run independent tasks concurrently, which suits captions because none depends on another. The developer can also pack several items into each request, for example ten captions at a time.

Each lever brings a new constraint. Rate limits become the bound on how fast the job can go. Packing changes what the model reads, since every caption now sits beside nine others, so the site's eval has to confirm that tag quality held before the packed version counts as a win.